Get Tunnel, the deprecated Admin API endpoint `GET /v1/organizations/tunnels/{tunnel_id}`, has one path parameter: `tunnel_id`, a string holding the ID of the MCP tunnel to retrieve. It also accepts two headers. `anthropic-version` is an optional string, and `anthropic-beta` is an array of `AnthropicBeta` values. The endpoint will be removed after a migration window, and `/v1/tunnels` on the Claude API supersedes it for new integrations.